The Basic Docs plugin on the Claude marketplace is presented first as a way to fill out government forms such as the W-9, the I-9 and the DS-11, but its listing names further uses. A person can ask Claude what a visa asks for. A person can also have Claude make an invoice or a résumé. The listing notes that the plugin does not give legal advice and hands nothing in.